**Finding both native and shared skills**

To pick up skills stored in its own native location as well as skills shared between clients, an agent can look in two places per scope. For a project, those are `<project>/.<your-client>/skills/` (native) and `<project>/.agents/skills/` (cross-client). For a user, they are `~/.<your-client>/skills/` (native) and `~/.agents/skills/` (cross-client). Developers adding Agent Skills support are encouraged to consider both the client-specific directory and the `.agents/skills/` convention at each level.